**Best practices for plugin developers in plugin-dev's MCP authentication reference**

The plugin-dev MCP authentication reference summarizes seven practices for developers of Claude Code plugins that connect to Model Context Protocol servers:

1. Prefer OAuth when the service supports it.
2. Use environment variables for tokens.
3. Document all required variables in the README.
4. Provide setup instructions with examples.
5. Never commit credentials.
6. Use HTTPS/WSS only.
7. Test authentication thoroughly.